**Installed all the sandbox dependencies on my Ubuntu 24.04 server. Claude Desktop still reports `cannot_start` over SSH. Why?**

Having Claude Code's sandbox dependencies on the host doesn't guarantee that the sandbox starts. The `reason` `cannot_start` means that the sandbox is turned on but isn't running, and missing dependencies are only one possible cause. Ubuntu 24.04 without an AppArmor profile for bubblewrap is a known example of a host that has the dependencies and still reports it, so check for that profile on your server. Test the fix in a new session, and to confirm that the sandbox runs, ask Claude there to run the two commands under "Check that sandboxing works".